Vuetify MCP, the Vuetify ecosystem's official hosted Model Context Protocol server, has two levels of access. Its public documentation tools work with no account. Creating or updating Vuetify Bins, Playground demos and vtfy.link short URLs is handled differently: those actions use Vuetify One OAuth, and the Claude marketplace listing specifies that this is "not a pasted API key."